**Q: Our product exposes an MCP server behind OAuth. How would I know *which* Claude Managed Agents agent is calling, so the token belongs to that agent?**

Accept workload authorization grants, a beta feature of Claude Managed Agents on the Claude API that is available by request. When an agent needs access, Anthropic sends your token endpoint a grant: a short-lived, signed JSON Web Token (JWT) that identifies both the agent and the organization running it. Your OAuth authorization server verifies that JWT and replies with an access token for your MCP server. The agent therefore gets in with its own identity. This setup is for teams that operate the MCP server together with its authorization server.